Borrowing a habit from order imports, a developer at a print-on-demand T-shirt shop fetches Anthropic's flagged cases by creation time. Orders made since the last run are found that way, so it seemed natural.

For Safety Cases in the Safety Cases API (beta, part of the Compliance API), a `created_at` filter has two gaps. It misses a Safety Case that closes or gets a Safety Notice, a message from Anthropic, after the job first read it. It can also miss a new Safety Case.

Filtering on `updated_at` avoids both. A list request with `updated_at[gte]` returns the Safety Cases that opened, closed or got a Safety Notice since the time sent. The job stores the largest `updated_at` it reads, sends it on the next run, and updates its copy of each Safety Case by `id`.